**Resumable Messages and thinking that fills `max_tokens`**

Resumable Messages is a Claude API feature that lets Claude continue the same reasoning in another request. It applies when thinking has used all of `max_tokens`, the request's limit on thinking and answer text combined. In that situation the first response runs out of tokens while Claude is still reasoning, and Resumable Messages allows a later request to carry that reasoning forward.